Screenwriters love their drafting assistant until it freezes. A few times a day a reply hangs, and the logs show that in those tasks Claude wasn't writing much at all. The app was waiting to retry, bumping into its rate limit, or compacting a long session while the writer sat there.

These slow outliers are stalls, and on the Claude API they have three levers. Retry settings deal with time lost around failed attempts. Rate-limit headroom keeps traffic clear of the limit. Compaction runs off the user's path, so that the writer isn't waiting on it.

Finding the cause first matters, because other outliers need other levers: hedged requests fit variance and add a second attempt's cost for each task that reaches the deadline, while limits and signals fit long work, where a stop that fires costs an answer.